The support lead at a coffee roaster files a bug against the in-house prompt filter: an employee's message about an unreleased blend was refused on claude.ai, yet the text is plainly visible in her chat. He suspects that the filter ran too late.

It ran on time. The filter is the company's AI security server for Inference hooks, the Claude Enterprise feature that obtains an allow or deny verdict before inference runs. A denied request never reaches the model, and each denial is recorded in the organization's Activity Feed, where the developer can confirm this one.

Blocking a message is separate from erasing it. The Claude product in use stores prompts under its own data retention rules, whether or not hooks are on. On claude.ai, a message that a hook blocks stays in the conversation, which is what the support lead saw.